**An MCP Registry error about a misplaced DNS record**

An error from the official Model Context Protocol (MCP) Registry (currently in preview) that points to a misplaced record means two things are true. A well-formed MCPv1 TXT record was found at a known wrong selector, either `_mcp-auth.<domain>` or `_mcp-registry.<domain>`, and the requested domain itself had no such record. DNS authentication does not use those selector names for verification. The record has to be published at precisely the domain given to `mcp-publisher login dns` through `--domain`.